**Full clause quote won't fit in 200 words. Now what?**

Paraphrase it instead of cutting it. That is the rule in the stakeholder-summary skill of the commercial-legal plugin, from Anthropic's claude-for-legal repository, which caps summaries at under 200 words and otherwise requires quoting a clause's full conditional sentence. The paraphrase has to keep the condition. Take a clause saying that, except as expressly provided in the Order Form, renewal of promotional or one-time priced subscriptions resets to list price. The skill calls "For promotional pricing, renewal resets to list" a fair paraphrase. It rejects "renewal resets to list" because that wording promotes the exception to the rule.